**Briefing: the Delulus Director plugin**

Delulus Director is a plugin in the Claude marketplace, listed at claude.com/marketplace/plugins/delulus-director. Its audience is the students of one program, the Delulus Productions filmmaking course. The listing summarizes the plugin in one sentence: "Course guidance for students of the Delulus Productions filmmaking course: story, Script Draft, characters, directing, performance, editing and video prompts." An "Add to Claude" button appears on the same page.

**What comes with it**

Two items appear under "What's included":

1. **Delulus Director**, a connector that shares the plugin's name. It connects to director.delulus.productions.
2. **course-routing**, a component intended for Delulus Productions course work carried out with that connector.

**What course-routing covers**

The description of course-routing ties it directly to the connector and names kinds of course work that it is for. These include developing ideas, working on story and the Beat Map, the Script Draft, characters and Midjourney prompts, acting, and editing.

**How the parts relate**

The name Delulus Director refers to two things on the listing: the plugin as a whole, and the connector inside it that links to director.delulus.productions. The course-routing component is the other included part, and its stated use assumes the connector, since it is described as being for course work "with the Delulus Director connector."